Complex queries with several parts were a weak point in Hebbia's testing, because prior models kept dropping them. On the finance company's agent-system test, reported in July 2026, one model kept the whole request in hand at the same time. No part went unanswered, and each answer carried a citation back to the source it came from. The model that tracked these queries for Hebbia was Claude Fable 5.